Keeping SPIFFE workloads apart in Claude API federation comes down to two boundaries. The smaller boundary is the namespace, and it is preserved by giving each namespace a separate federation rule and a separate Anthropic service account instead of stretching one rule across several. The larger boundary is the SPIRE trust domain, which has its own signing keys and OIDC Discovery Provider. Preserve that one by registering each trust domain as its own federation issuer.